**How is extended thinking enabled on an older Claude model?**

*I maintain a Ruby job pinned to a Claude model from before adaptive thinking existed. How do I turn thinking on there, and are there limits on the number?*

Older models, those that predate adaptive thinking, use an explicit token budget. In the Anthropic Ruby SDK, pass `thinking: { type: "enabled", budget_tokens: N }` to `client.messages.create`.

Two rules bound `N`: it must be at least 1024, and it must be less than `max_tokens`. These arguments satisfy both:

```ruby
max_tokens: 16000,
thinking: { type: "enabled", budget_tokens: 4096 }
```

A budget of 16000 would break the second rule here, since equal isn't allowed. Revisit this setting when you upgrade: `budget_tokens` returns a 400 on Opus 4.7+, Sonnet 5+ and Fable / Mythos 5, 5.1 and 5.2.